`client.messages.create(..., stream=True)` in the Claude API Python SDK yields raw streaming events and performs no final-message accumulation. In other words, the SDK does not assemble the events into a complete message in this form. The `messages.stream()` helper differs: it accumulates state and provides `get_final_message()`.

```python
for event in client.messages.create(
    model="claude-opus-5-6",
    max_tokens=64000,
    messages=[{"role": "user", "content": "Write a story"}],
    stream=True,
):
    print(event.type)  # raw events; no final message is built
```